A two-person startup runs a study-help app on Claude 3.7 Sonnet, and its lead developer keeps hitting the per-minute ceilings on her account while the bill climbs. She wants relief without rewriting the app.

On March 13, 2025, Anthropic announced a set of token-saving updates to the Anthropic API for Claude 3.7 Sonnet that addressed both problems. There were three main updates: cache-aware rate limits, simpler prompt caching, and token-efficient tool use. Anthropic also introduced a new text_editor tool for making targeted edits to documents. According to Anthropic, the updates together would help developers process more requests within their existing rate limits and reduce costs with minimal code changes. Anthropic said the features were available that day to all Anthropic API customers, so she could begin adopting them immediately.